Keeping QuickBooks available in Claude past January 2027 takes three steps for users of the old connector. First comes a new connection: accountants are pointed to Intuit Accountant Suite [Beta], and other users to Intuit QuickBooks. Second, automations and skills are moved over. Third, the old connector is disconnected. That old connector is the one the Claude marketplace lists as "[Retiring] Intuit QuickBooks".